**Q: Google Drive is listed when I ask Claude Tag what it can access from the channel. So setup is finished and working, right?**

Run one more test. Appearing in the reply to `@Claude what can you access from this channel?` shows that the connector is live. To confirm that it works, ask Claude in that same thread to read something from the service, such as a named document for Google Drive or today's events for Google Calendar.

If you added the connector with Google sign-in, its reach is whatever the signed-in Google account can see. Share the relevant folders and calendars with that account in Google before you test, and pick a document or calendar that the account has access to.